**Q: I went to run `/ultrareview` on my local branch and the dialog mentioned uploading. I assumed it only looked at what I'd committed?**

That assumption isn't safe. Reviewing a local branch with `/ultrareview` in Claude Code may upload uncommitted changes to tracked files, meaning edits you have made to files that git already tracks but have not yet committed.

Claude Code 2.1.283 (September 25, 2026) changed the `/ultrareview` launch dialog to say so, which is the message you saw. The dialog appears at launch, so you can read the notice and check your working tree for unfinished edits to tracked files before you start the review of a local branch.